A counterexample to the key unproved step of a proof plan leaves an easy escape: carve out the class it belongs to and carry on. That escape is closed to the judge in `/math-proof:siege`, the math-proof plugin's skill that runs rounds of worker sub-agents. It is permitted only where a PROVED entry in the claims ledger already covers the excluded class and the chain cites this. Otherwise, once that "missing statement" is refuted as worded, the judge either corrects it and rebuilds the whole chain, or declares the line dead and moves to the next most promising one.